`[runner:fatal]` and `error:` lines are how a Claude Code self-hosted runner explains a failed start, but a runner that the host kills prints neither. If the output ends without either line, check whether the host or your orchestrator stopped the process, for example for exceeding a memory limit. Runners are the processes that execute Claude Code cloud sessions inside your network in a self-hosted environment, a feature in public beta on Team and Enterprise plans.